# Worked example: rolling out a required cost code in Claude Enterprise

An Owner at a consulting firm on a Claude Enterprise plan wants project spend reported by cost code. The tool is project tags (beta), which pair a category, the tag, with a code, the value, on each project.

**Creating the tag.** The Owner clicks "Create tag," names it `cost_code`, selects "Predefined values only," enters codes such as `CC-1042`, and turns on "Required." The list holds plain codes and nothing sensitive, because tag names and values can be seen by all users in the organization.

**Covering older projects.** The requirement reaches only new projects created on the web. The firm's existing projects are unaffected, so the Owner asks their editors to open each one, click "Add tag" under Tags, and pick a value.

**Checking upgraded projects.** Some teams later move to the new version of projects (beta). Upgrading copies a project's tags, but for any project upgraded on or before November 30, 2026, the tags may need to be added again. The Owner asks the creators of those projects to check, since only a creator can tag a project on the new version.

**Reading the report.** In Organization settings > Usage > Spend by project, the Owner selects `cost_code` in the "Group by" menu. Projects on the new version are labeled "Private project" there. New tags take about two hours to show up, and spend from before a tag took effect isn't counted toward it.